Connected sheets are a feature of Claude Sheets, the spreadsheets that Claude builds and edits together with a user and their team. With a connected sheet, the user fills a tab from a connector and can later refresh that tab with a click. The refresh takes the place of exporting the data again. Anthropic listed connected sheets among the features newly usable when Claude Sheets became generally available.